**The Test users list**

**Test users** is a list on an OAuth app that controls who can link the app until it is live. For Linked billing (beta, Claude API), the developer adds the Claude email address of the person who will approve for the test customer, the developer's second Claude organization used for trying the flow. That person needs the Admin or Billing role in the test customer's organization.